**I assumed `jsonSchemaOutputFormat` passes my schema along untouched. Is that right?**

Not by default. In the Anthropic TypeScript SDK, `jsonSchemaOutputFormat(schema, options?)` builds a JSON schema output format for structured outputs from a raw JSON schema, and it has a `transform?: boolean` option. That option decides whether the schema is transformed for Claude compatibility, and its default is `true`. So a call with only the schema argument applies the transformation. To turn it off, set the option to `false`:

```ts
import { jsonSchemaOutputFormat } from '@anthropic-ai/sdk/helpers/json-schema';

const format = jsonSchemaOutputFormat(schema, { transform: false });
```

Either way, the returned format goes in `output_config.format` on a `client.messages.parse()` call.